**When the open file or email isn't enough**

The workbook, deck, document, or email in front of you may not hold everything Claude needs for a task. An Excel model, for example, might depend on financial data that lives in an outside tool. In Claude for Excel, Claude for PowerPoint, Claude for Word, and Claude for Outlook (the Claude for M365 add-ins), the feature that brings in this outside context by connecting external tools is called Connectors.